A product manager, Oliver, types "What repositories do I have?" into his team's assistant and wants to explain to colleagues what happens before the reply appears. The assistant uses Claude with the Model Context Protocol (MCP): its server holds an MCP client that talks to a GitHub MCP server providing tools.

1. The question reaches the application's server.
2. The server asks the MCP client for tools; the client sends a ListToolsRequest and receives a ListToolsResult.
3. The server sends the query and tools to Claude.
4. Claude decides to call a tool.
5. The server asks the client to run it; a CallToolRequest goes to the MCP server, which calls the GitHub API.
6. Repository data returns as a CallToolResult, and the server sends the results to Claude.
7. Claude writes the final answer, which the server delivers to Oliver.